**`message-threads-2026-08-12` alongside Resumable Messages**

`message-threads-2026-08-12` is one of two beta headers required on a Claude API message thread that uses Resumable Messages, the beta for resuming paused turns. The other is `resumption-2026-10-08`. Both belong on every request of the thread, including the first request and each one that resumes a turn. Sending them doesn't guarantee a resumption token: a response on a thread might not get one, so code has to handle that case.